# Whose traffic is it? Sandbox and server networking in self-hosted Claude Managed Agents

A Kubernetes deployment of self-hosted Claude Managed Agents has two sources of outbound traffic. One is the sandbox pod, where a worker runs the agent's shell and file tools. The other is your server, which makes the model calls and connects to MCP servers. The `egress.mode` setting in `cma-values.yaml`, the values file of the `cma-sandboxes` Helm chart, governs only the first.

All three modes share two destinations: your servers and the dispatcher, which gives each session its pod. The path to the servers is opened by `egress.cmaServer`, which names the server pods' namespace, label, and port:

```yaml
egress:
  cmaServer:
    pods:
      namespace: cma-server
      matchLabels:
        anthropic.com/role: server
    port: 8400
```

The modes differ in what they add. The default, `closed`, adds nothing, and its sandboxes have no DNS server. With `publicInternet`, sandboxes also get a DNS server and the public internet. With `gateway`, they reach the hosts that you list, through the egress gateway.

This division explains why an agent in a `closed` sandbox still gets model responses and still uses MCP servers: that traffic leaves from the server, so it works in every mode. It also marks a limit of the setting. An agent can send data through model calls and MCP servers however narrow the mode is.

The same division bears on the `gateway` host list. It may seem natural to add `api.anthropic.com`, but these sandboxes don't need it. Leave it off, because code that brings a Developer API key of its own could use it to send data out. Every listed host that accepts uploads, such as a Git host, is likewise somewhere that sandbox code can send data, so the list should hold only hosts that commands need.